Missing metric definitions, undocumented table relationships, new terminology or a whole new data domain such as finance, product or marketing are the usual gaps in an existing data analysis skill. To find them, Claude is told to load the skill (uploaded as a zip or folder, or already present in the session), read what SKILL.md and the reference files document, and ask which domain lacks context and which queries fail or return wrong results. These are the opening steps of Iteration Mode in data-context-extractor, from Anthropic's anthropics/knowledge-work-plugins repository.